# Troubleshooting: Claude Code Remote Control became unavailable after a telemetry opt-out

**Symptom.** Remote Control, the Claude Code feature that syncs a session running on your machine across devices, stopped being available after you changed environment variables.

**Likely cause.** Either `DISABLE_TELEMETRY` or `CLAUDE_CODE_DISABLE_NONESSENTIAL_TRAFFIC` is set. Both variables also turn off feature-flag evaluation, and that can make Remote Control unavailable. `DISABLE_ERROR_REPORTING` leaves feature-flag evaluation alone.

**What each variable controls.** Claude Code sends two kinds of operational telemetry, usage metrics and error reports. `DISABLE_TELEMETRY=1` stops the metrics, `DISABLE_ERROR_REPORTING=1` stops the error reports, and `CLAUDE_CODE_DISABLE_NONESSENTIAL_TRAFFIC` disables all non-essential traffic at once.

**Fix.** Remove the two variables that disable feature-flag evaluation:

```bash
unset DISABLE_TELEMETRY
unset CLAUDE_CODE_DISABLE_NONESSENTIAL_TRAFFIC
```

Before making that change, consider what the metrics contain. They describe latency, reliability, and usage patterns, they travel over TLS to Anthropic and to third-party logging infrastructure, and they never include code, prompts, or file paths.

You can keep `DISABLE_ERROR_REPORTING=1` in place. It changes something only if error reporting would otherwise be on, which requires all four of these conditions: a sign-in with a Claude Pro, Max, or Ultra subscription, Claude Code v2.1.198 or later, a direct connection to the Claude API, and no zero data retention or HIPAA agreement for your organization.

**Data note.** A Remote Control session follows the local Claude Code data flow, since all execution happens on your machine. While the session is connected, its transcript is also stored on Anthropic servers so that the conversation stays in sync across devices.